**I copied my headers from an ordinary Claude API request into Postman to try creating a Managed Agents session. Is `anthropic-beta` optional? And does the version have to be exactly `2026-10-21`?**

The beta header is mandatory. Claude Managed Agents endpoints such as agents and sessions need it in addition to the API key and version header that every endpoint requires. A complete set looks like this:

```
x-api-key: <key>
anthropic-version: 2026-10-21
anthropic-beta: managed-agents-2026-04-01
```

You can replace the first line with `Authorization: Bearer <key>`. On the version question, the `anthropic-version` header itself is required, and `2026-10-21` is one example of a value for it. When you move on to memory store endpoints in Postman, change the beta value to `agent-memory-2026-07-22`, and don't send both, since that returns a 400.